Last week Priya, office manager at a hospice foundation, answered all of Claude's questions about where the foundation keeps its records. Today, in a new chat, Claude doesn't have the list of locations they made.

The likely cause is that memory was off. The `/where-things-live` skill in Claude for Nonprofits, used in Claude Cowork, makes a map of where each kind of record is kept. Its requirements are memory turned on and a task that runs in the cloud. The skill still runs without memory, but the map then isn't saved for later chats. Priya should turn memory on, use a cloud task and run the skill again. Little preparation is involved: no documents are required, only a general sense of where her team keeps each kind of record. Claude confirms when the map is saved to memory.